**I maintain a log scrubber for our Claude Code self-hosted runner, and it spots the OAuth token by matching `oat01-`. That still catches everything, right?**

No, not as of Claude Code 2.1.332. That release changed the self-hosted runner's `CLAUDE_CODE_OAUTH_TOKEN` so that its prefix can end in `oat02-` as well as `oat01-`. Both forms are possible, so a pattern that looks only for `oat01-` will miss a token whose prefix ends in `oat02-`. Anthropic's changelog for Claude Code advises updating any proxy rules and log scrubbers that match `oat01-`, and it also says to mask the whole value of the token.